Raj, a freelance developer, wants Claude to browse a client's staging site and try out its forms. To save setup time, he considers letting it control the desktop he works on every day.

That shortcut is the wrong way to run computer use, the Claude feature that takes screenshots, clicks and types in a desktop environment. Computer use should always run in an isolated environment, for security. Isolation is crucial because it lets Claude interact with applications and websites without risk to Raj's personal data or system security.

The typical way to get that isolation is a Docker container running a desktop environment, with a browser instance that Claude can control and a chat interface for instructions. Raj sends Claude to the staging site from inside that container, completely separated from his main system.